A compliance trainer is building a slide that contrasts Australia's and China's approaches to personal data, and he needs two or three defining features for each country.

He finds them in the compliance-check skill of Anthropic's legal plugin, which lists both laws among the regulations to monitor. For Australia, the law is the Privacy Act, which the skill distinguishes by the Australian Privacy Principles (APPs) and a notifiable data breaches scheme. For China, the law is PIPL, which the skill marks out for strict cross-border transfer rules, data localization requirements and oversight by the CAC.

His slide can therefore pair Australia with its principles and breach scheme, and China with limits on moving data abroad. The skill does not provide legal advice and says regulatory requirements change frequently, so he verifies both entries with authoritative sources before presenting.